Which Bundle does this attachment belong to? The attachment record can't answer that, because it has no Bundle ID in it. Code that tracks where Claude Tag Bundles are attached in Slack should keep each Bundle's ID next to the attachment's ID, since requests for the record take both. This record of one Bundle attached to one channel or workspace is the Bundle target (`beta_claude_tag_bundle_target`, on `beta/organization/claude_tag/bundles/targets`). It belongs to the Claude Tag API, a beta limited to Claude Enterprise organizations.